**Q: I only reworded instructions in the healthcare contracts SKILL.md and one of the reader agent files, no code. How is a change like that supposed to be verified?**

The contracts `verify` skill in anthropics/healthcare says there is no cheap harness for prose changes to SKILL.md or `agents/documents-reader-*.md`. It tells Claude to check internal consistency instead: tool names in the prose must match what the documents MCP server returns from `tools/list`, and every referenced file path must exist. If the edit changes the protocol, there is one more step. The skill says to drive at least the mechanical tool calls that the prose mandates, exactly as they are written.